**Q: I want my console log to show which tool the agent is running and any errors from the session. Which fields do I read in the PHP SDK for Managed Agents?**

Two event types cover this. An `agent.tool_use` event has the tool's name in `$event->name`. A `session.error` event has its message under `$event->error`, which you should read with PHP's null-safe operator `?->` and a fallback value: `$event->error?->message ?? 'unknown'`.

```php
foreach ($stream as $event) {
    match ($event->type) {
        'agent.tool_use' => print("\n[Using tool: {$event->name}]\n"),
        'session.error' => printf("\n[Error: %s]", $event->error?->message ?? 'unknown'),
        default => null,
    };
}
```

Here `$stream` is the Claude Managed Agents session event stream opened with the beta method `$client->beta->sessions->events->streamStream()`. If the error or its message is null, the log prints `unknown`.